A logistics company keeps its shipment-tracking MCP (Model Context Protocol) server inside a private network, and dispatchers want to query it from claude.ai. The network engineer reviewing the plan asks which way the traffic between the network and Anthropic gets started, so she can write the firewall rule.

An MCP tunnel in Claude Enterprise fits here, since it lets an organization add a private MCP server as a custom connector. The tunnel stack, a few containers from Anthropic's published images that run in your network, needs outbound connections to Anthropic. The `tunnel-client` container opens them with a connect token and stays connected. When a dispatcher uses the connector, Claude's encrypted request passes through the tunnel client to the `mcp-proxy` container, which forwards it to the MCP server. Her firewall rule therefore has to permit the stack's outbound traffic to Anthropic.